**Q: I remember a Gradial number like 300 hours dropping to under 10. Do I have that right?**

You do. According to Anthropic's case study on Gradial's use of Claude Opus 4.7, bulk component update operations that used to take 300+ hours could be done in less than 10 hours, with perfect accuracy. The figure applies to those bulk content operations rather than to whole campaigns. Gradial co-founder and CEO Doug Tallmadge tied such savings to first-pass accuracy: "Improvements in first-pass accuracy on content operations tasks can automate work that would otherwise require hundreds of hours of effort and QA." He said the time savings allow teams to scale to deliver more contextual, personalized experiences.